"That address is already a connected authorization server's audience. Enter this server's own issuer URL." is an error in Claude Tag's **Connect an authorization server** dialog. It appears when the **Issuer URL** value, or the token endpoint if **Issuer URL** is empty, is already the audience or token endpoint of another connected server. **Federated agent access** doesn't let two authorization servers share an audience, since a token minted for one would be valid at the other.